**A success banner that promises too much**

"Billing is active" can be untrue at the moment a customer returns from approving your Claude Platform OAuth app (beta). An organization can complete the link before Anthropic is able to bill it, such as one with no billing set up, and Claude API requests billed to it can be refused with `user_profile_not_billable`. After the Linked billing code exchange, the accurate status to show is "linked."